# A conversation about a job queue that already retries

*Two developers discuss a worker that calls the Claude API through the Anthropic TypeScript SDK.*

**Mara:** Our queue re-runs failed jobs. Does the SDK add attempts on top of that?

**Ilya:** By default, yes. `maxRetries` is 2, so every run of the job can send the request three times.

**Mara:** For any failure?

**Ilya:** For connection errors, timeouts, 408, 409, 429 and the 5xx range. A response with an `x-should-retry` header of `true` or `false` is handled by that header instead of its status.

**Mara:** I want the queue in charge, except for the one call that a user waits on.

**Ilya:** Set the default in the constructor and override it in that call's second argument:

```typescript
const client = new Anthropic({ maxRetries: 0 });

await client.messages.create(
  {
    max_tokens: 1024,
    messages: [{ role: "user", content: "Hello, Claude" }],
    model: "claude-opus-5-6"
  },
  { maxRetries: 5, timeout: 120 * 1000 }
);
```

**Mara:** Is that two minutes overall?

**Ilya:** Per attempt, in milliseconds, replacing the 10-minute default. You see `APIConnectionTimeoutError` only when the final attempt times out as well.

**Mara:** Two minutes is plenty for connecting.

**Ilya:** It has to cover more. This call doesn't stream, and the API sends headers only after the response is complete. The two minutes include all the time Claude takes to respond and the reading of the body.

**Mara:** Any side effects?

**Ilya:** One. Setting `timeout`, on the client or the request, disables the SDK's long-request check, which normally blocks a non-streaming Messages request with `max_tokens` above 21,333.